Two teammates compare notes after a flaky afternoon. On Leila's laptop, Claude Code halted the turn with `Auto mode is unavailable — the server returned no safety verdict for the last 10 responses, so Claude stopped.` On Owen's older install, blocked actions piled up one after another and the turn never halted.

A version difference explains it. Auto mode relies on server-side classifier review to get a safety verdict for actions. Before v2.1.280, Claude Code denied every action from a response lacking a verdict right away, and it never stopped the turn for that reason.

From v2.1.280 on, Claude Code waits before some of these `gave no verdict` denials so that Claude's next attempt doesn't follow at once, and auto mode can stop the turn after repeated responses with no verdict. Owen is seeing the earlier behavior if his version is below v2.1.280.